The containers are running, the route is defined, and a developer at a boat-rental marketplace pastes the new address into Chrome to see whether the private fleet-availability server answers. She tries the same address from a terminal:

```bash
curl https://docs.abc123.tunnel.anthropic.com/mcp
```

Neither check says anything about the setup. That address belongs to a Claude Enterprise MCP tunnel, which links claude.ai to a private Model Context Protocol (MCP) server. Only Claude can send requests to the tunnel domain (here `abc123.tunnel.anthropic.com`), so a browser and `curl` are both the wrong tools.

The test has to come from Claude. An Owner, meaning a member with the Owner or Primary Owner role, adds the URL as a connector under **Organization settings > Connectors**. The developer then uses that connector in claude.ai to trigger a tool call, such as a lookup of which boats are free on Saturday.